Students who finish a science task early need an extension aligned to the standard that makes them use the lesson's foregrounded science and engineering practice (SEP), not busywork. That extension has to be written for students, stored in `shared.anchor_activity`, printed on each of the three tier worksheets and placed at the end of the lesson plan. Describing it in the plan without printing it is treated as a failure. Anthropic's `k12-lesson-differentiation` skill calls this required element the anchor activity.